**Decision guide: which employment-legal skill fits the task**

The Employment Counsel Plugin (`employment-legal`), part of Anthropic's anthropics/claude-for-legal repository on GitHub, handles in-house employment law work: hiring review, termination review, policy drafting, handbook updates and jurisdiction-aware wage and hour Q&A. During its first-run setup, called cold-start, it learns the company's jurisdictional footprint, which tells it the states involved and how each one differs.

**Start with your role.** Employment counsel mainly use it for termination review, policy drafting and wage/hour analysis. HR business partners use it for hiring review, handbook questions and first-line wage/hour Q&A. The general counsel (GC) receives escalations for high-risk terminations and RIFs (reductions in force).

**Then match the situation to a skill.**

| Situation | Skill | Result |
|---|---|---|
| An offer letter or restrictive covenant needs checking | `/employment-legal:hiring-review` | A review with a jurisdiction check |
| A termination is under consideration | `/employment-legal:termination-review` | A review that detects high-risk flags |
| A worker engagement has been proposed | `/employment-legal:worker-classification` | A classification with misclassification gaps flagged |
| A new policy is needed | `/employment-legal:policy-drafting [topic]` | A draft with state supplements where needed |
| A wage/hour or general employment question arrives | `/employment-legal:wage-hour-qa [question]` | A jurisdiction-aware answer |
| Handbook changes have been proposed | handbook-updates | A diff against the current handbook, with state supplement impact flagged |

The two policy-related skills differ in their starting point. Choose `policy-drafting` when the text has yet to be written, and choose handbook-updates when proposed changes exist and must be compared with the current handbook. Whichever skill runs, its output is a draft for attorney review.